**`Anthropic\Vertex\Client` and `Anthropic\GoogleCloud\Client` side by side**

`Anthropic\Vertex\Client` and `Anthropic\GoogleCloud\Client` are the Anthropic PHP SDK's two Google Cloud clients. They correspond to two offerings that differ in who manages them.

| Class | Offering | Status |
|---|---|---|
| `Anthropic\Vertex\Client` | Claude Models on Google Cloud (Google managed) | Not marked beta |
| `Anthropic\GoogleCloud\Client` | Claude Models on Google Cloud (Anthropic managed) | Beta |

The class whose name contains `GoogleCloud` is the Anthropic managed one.